Three different needs map to three October 2025 Skills recipes in the Claude Cookbook. Creating documents, analyzing data, and automating workflows with Claude's Excel, PowerPoint, and PDF skills is the subject of "Introduction to Claude Skills." Building financial dashboards or portfolio analytics with those skills is covered by "Claude Skills for financial applications." An organization that wants to create, deploy, and manage skills for its own specialized workflows should open "Building custom Skills for Claude."